A waitlist and premium pricing were the terms for getting quicker output from Claude Opus 4.6 on February 7, 2026. In return, output token generation ran up to 2.5x as fast. Anthropic released the capability as a research preview, and Claude API requests controlled it with the `speed` parameter. The name of this option is fast mode.